**A price list available on disk in every run**

A wholesale bakery's part-time developer, Amal, set up an agent that drafts quotes for cafés. It needs the current price spreadsheet each time, and Amal has been copying the rows into the first message by hand.

A `file` resource in a Managed Agents deployment solves this by mounting a file into each session's container. The file must have been uploaded earlier via the Files API, and the resource identifies it by `file_id`. Amal adds the entry to the `resources` array of the Claude API's beta `POST /v1/deployments` request:

```json
"resources": [
  {
    "type": "file",
    "file_id": "FILE_ID",
    "mount_path": "/workspace/prices.csv"
  }
]
```

The `mount_path` field is optional. Without it, the file appears at `/mnt/session/uploads/<file_id>`. Amal sets a path of her own so that her instruction to the agent can mention a readable filename.